Schemas need a review when structured outputs or strict tools move to Claude Opus 5.6 from Claude Sonnet 5, Claude Sonnet 5.5, or Claude Opus 4.1, 4.5, 4.6, 4.7, 4.8, 5, or 5.5. Add handling for results that fail the schema, and delete nonstandard keywords such as `nullable`. On Claude Opus 4.1 and 4.5 code, the old `output_format` field also changes to `output_config.format` in the Messages API. Its SDK spellings differ:

| SDK | Field |
|---|---|
| Ruby | `output_config.format_` |
| Java, PHP | `outputConfig.format` |
| C#, Go | `OutputConfig.Format` |